A craft brewery generates tasting notes in a build job whose container image was frozen many months ago. The job exports the right Google Cloud project and workspace variables, yet Anthropic's `ant` command-line tool stops with an authentication error.

The likely cause is the age of the tool. An `ant` version without support for Claude Models on Google Cloud (Anthropic managed) ignores the `ANTHROPIC_GOOGLE_CLOUD_*` environment variables entirely. It then does one of two things. It fails with an authentication error, as it did here, or it sends the request to the Claude API using any other credential that has been set up. The second outcome is harder to notice, because the request goes somewhere other than the Google Cloud project.

Before using `ant` in place of an SDK, install it or update it to the latest version. For the brewery, that means rebuilding the image with the current CLI.